**Is there an Admin API field for confirming our BAA when we attach a customer-owned storage bucket? And what is `workspace_policy_violation`, which a teammate ran into on the same call?**

The fix for the BAA case is in the Claude Console. An attach request for Enterprise Frontier Safeguards (EFS, in beta) returns `baa_confirmation_required` in `error.details.error_code` when your organization has a Business Associate Agreement (BAA). Turn on EFS in the Claude Console and select the checkbox about protected health information.

Your teammate's code has a separate cause. `workspace_policy_violation` means that your organization's own policy refuses the request. One example is a policy that requires Anthropic Human Review, which EFS needs off. With both codes, the failed request changes nothing unless its `message` lists changes that were saved.